**What does not happen to personal data in Claude's training material**

A person whose details appear in model training data might wonder whether the details will be used to reach them, profile them or advertise to them, or be sold on to another party. None of these is a use that Anthropic makes of personal data included in the data that trains Claude. The only role the data plays is in teaching the models about language, including how to understand it and how to respond. That limit is Anthropic's stated commitment on personal data in model training.